**The 30-second skew window**

The skew window is the 30-second tolerance that Workload Identity Federation on Claude Platform applies to a JWT's time claims during a token exchange. Within that allowance, `exp` has to be in the future, while `nbf` and `iat` have to be in the past. A drifted clock on the workload host can lead Anthropic to reject a token that is valid in every other respect.